**PR Steward setup says the GitHub connector isn't enabled**

*Trying to set up PR Steward so Claude can watch our pull requests. The Claude Ship page shows "The GitHub connector is not enabled for your organization." I can't find a switch for it on that page. Where is it?*

The fix is on a different admin page. Go to **Organization settings > Connectors** at https://claude.ai/admin-settings/connectors and turn on the GitHub connector there. Then you can return to the **Claude Ship** page (https://claude.ai/admin-settings/claude-ship) to continue the PR Steward setup. Take care to pick **Connectors** and not **Git providers**: the Git providers page is the one to visit when a repository is missing from the list after you click **Add**.